To raise a desktop notification from a hook, the interactive Claude Code CLI can write an escape sequence like OSC 9 or OSC 777 for you. An application running on the TypeScript Agent SDK gets no such effect, since the SDK disregards the value. The allowlist is narrow: notification and title OSCs numbered 0, 1, 2, 9, 99 or 777, and BEL. One disallowed part causes the entire string to be dropped, not only that part. The hook supplies the string in the `terminalSequence` field of its `SyncHookJSONOutput`.

```typescript
type Sequence = SyncHookJSONOutput["terminalSequence"]; // string | undefined
```